A tea importer's tasting-notes assistant is installed, and the developer wants to send a first test request. He left the tunnel ID blank, so he never typed a hostname and has no idea what address to give Claude.

After a programmatic-access install of the Anthropic Helm chart for MCP tunnels on Claude Platform (research preview), the tunnel domain is available in two places. The cluster holds it in a Secret:

```bash
kubectl -n mcp-tunnel get secret mcp-tunnel \
  -o jsonpath='{.data.tunnel-domain}' | base64 -d
```

The Claude Console shows it on the tunnel's detail page, opened from `platform.claude.com/workspaces/default/resources/mcp-tunnels`. He must first select the workspace holding the tunnel in the sidebar's workspace picker. With the domain in hand he verifies using `https://<route>.<your-tunnel-domain>/<path>` in a Managed Agent session or a Messages API request.